**Included API credits don't roll over or turn into cash**

Jin builds side projects on weekends and pays for Claude Max. His plan comes with a monthly allowance for calling Claude from code, and he barely touched it this month. He is drafting a message asking for the unused value back, or at least to save it for a bigger project in spring.

The allowance is the monthly API credits included with Claude Max, Ultra, and Team plans, and neither request will work. These credits come with the plan and aren't purchased, so they can't be refunded. They also expire at the end of each billing cycle, so they can't be stockpiled. To get value from them, Jin needs to use each month's credits within that billing cycle. They differ from usage credits, which are purchased and whose balance stays on the account after cancelling.